**Q:** Anthropic Go SDK. Two response fields both report `.Valid() == false`. One was sent as `null`, the other wasn't sent at all. Can I distinguish them?

**A:** Yes, with `.Raw()`. Each response struct has a `JSON` field of per-property metadata, and calling `.Raw()` on an entry hands back the raw JSON for that property as a string. An explicit null comes back as `"null"`, which equals `respjson.Null`. A property that was left out comes back as the empty string, which equals `respjson.Omitted`. A real value comes back as its JSON text.

```go
// Animal is an example response struct with Name, Owners and Age
raw := `{"owners": 1, "name": null}`
var res Animal
json.Unmarshal([]byte(raw), &res)

res.JSON.Owners.Raw()                  // "1"
res.JSON.Name.Raw() == respjson.Null   // true: sent as null
res.JSON.Age.Raw() == respjson.Omitted // true: never sent
```